**My old client code treats `stop_reason` as one of four values: `end_turn`, `max_tokens`, `stop_sequence` and `tool_use`. Is that still the full set on the beta Claude Messages API?**

It isn't. The `stop_reason` field, which gives the reason a response stopped, has ten possible values in a beta `POST /v1/messages` response. Your four are valid, and the other six are `pause_turn`, `server_timeout`, `compaction`, `refusal`, `model_context_window_exceeded` and `schema_enforcement_failed`. Add branches for them, because some need action: `pause_turn` is continued with another request, and a `schema_enforcement_failed` response has to be discarded.

The field can also be null, in one place only: the `message_start` event of a streaming response. A streaming parser should allow for that null.